**Restricting the network hosts of a Code session**

To confine Code sessions in Claude Desktop on 3P to a chosen set of hosts, an administrator relies on a managed policy made of a network sandbox, `allowManagedDomainsOnly`, and matching `WebFetch` allow rules. The confinement has gaps. Some devices don't run the sandbox, and on those that do, it excludes hooks, local MCP servers, mods, and other processes. The `WebFetch` rules permit the listed hosts without blocking the rest, object entries may apply differently, and a separate Claude Code policy can replace it. The key behind this policy is `allowedEgressHosts`.